**`sources.reply_mode` in Claude Tag**

`sources.reply_mode` names the settings level that a Claude Tag `reply_mode` value comes from in the beta Claude API. When the channel stores a reply mode, this entry names the channel. When the request sets `include_inherited=true`, which asks for the settings that actually apply, and no mode is stored, the entry is `default`, meaning the built-in default applies.

```json
"reply_mode": { "type": "default" }
```